Lena's weekly report lumps together two kinds of sign-in attempt: those from automated workloads swapping identity tokens, and those from an app authenticating through its identity provider. Her manager wants them counted separately.

Both kinds arrive as `platform_federated_authentication` activities in the Claude Compliance API feed (`GET /v1/compliance/activities`), and `event_data.oauth_app_id` helps tell them apart. It names the OAuth app that the caller requested to authenticate as, with a value like "clid_01HXZ4...". When the caller was not authenticating as an OAuth app, the field is absent.

In Python, given one parsed activity:

```python
event = activity.get("event_data") or {}
is_oauth_app_attempt = event.get("oauth_app_id") is not None
```

The ID reflects what the caller asked for, so Lena still checks `status.outcome` to see how the attempt ended.